Internal HR or legal standards may lie behind a business's job post layout even when the user never brings them up, and replacing the layout without notice could clash with them. For that reason an existing format is treated as authoritative, and Claude is directed to ask one question before adding to it. This reasoning is given in gotchas.md, the pitfalls reference of the job-post-builder skill in Anthropic's small-business plugin, which calls the user's format "the source of truth."